`allowedWorkspaceFolders`, the list of folders that users may attach in Claude Desktop on third-party (3P), also affects where project files are kept in version 20.24353.0 or later. If the list leaves out `~/Claude/Projects`, the app keeps the files that users add to a project in `Claude/Projects` inside a listed folder that is in the user's home folder. Listing either `~/Documents` or `~/Documents/Claude` puts the files in `~/Documents/Claude/Projects`. If a user shares that listed folder with other people, those people can read the project's files.